Clarity and directness are the two key principles that Anthropic's "Building with the Claude API" course sets for the first line of a prompt to Claude. Applied together, they call for simple language that leaves no room for ambiguity about what Claude is supposed to do. Clarity covers plain wording and an exact statement of the task, while directness covers how the request is structured.